**Q: I'm leaving Claude, but I have months of chats I'd like to hang on to. What should I do before I close my account?**

Export your Claude data first, and do it on web or desktop. The order matters because account deletion is permanent: after you delete a Claude account, you lose access to your conversations, projects and other saved data, and you can't recover the account to go back for them. Even if you plan to delete the account from Claude for iOS or Claude for Android, handle the export on web or desktop before you tap the delete option.